A freelancer has a video room for a yoga studio working, and the owner now asks for the instructor's words to appear on screen as she talks. He wants to know which calls switch this on.

The Zoom Video SDK for Web enables live transcription when the app calls `startLiveTranscription()`. The app should also set the speaking language, which tells the system what language the user is speaking. According to the Zoom plugin's live transcription guide in Anthropic's knowledge-work-plugins repository, live transcription must be enabled on the Zoom account and the session must have the feature available. Both calls go through the transcription client, obtained after joining the session:

```javascript
import { LiveTranscriptionLanguage } from '@zoom/videosdk';

const transcriptionClient = client.getLiveTranscriptionClient();

await transcriptionClient.startLiveTranscription();
await transcriptionClient.setSpeakingLanguage(
  LiveTranscriptionLanguage.English
);
```